**`kubectl logs` with `-c tunnel-client` for an MCP tunnel**

`kubectl logs` with `-c tunnel-client` reads the tunnel client's log on a Helm install of a Claude Enterprise MCP tunnel. The full command covers the `tunnel-client` container of the pods labeled `app.kubernetes.io/component=gateway` and filters the result:

```bash
kubectl -n mcp-tunnel logs -l app.kubernetes.io/component=gateway -c tunnel-client --prefix --tail=-1 |
  grep -E "relay authenticated|at capacity"
```

It is used to verify the connection after a forward proxy setup. `relay authenticated` means that Anthropic accepted the connect token. If the install has another install name, write that name where `mcp-tunnel` stands.